**FinancialAction (TRES Finance enum)**

FinancialAction is the TRES Finance enum that supplies the value of `subtxType`, an optional field of a rollup rule (a rule that aggregates repetitive sub-transactions into daily or monthly entries). The tres-rollup-rules skill in the TRES Finance plugin for Claude Code lists 34 values:

```
TRACE_TRANSFER, TOKEN_TRANSFER, NATIVE_TRANSFER, DELEGATION, UNDELEGATION,
VEST, UNVEST, VALIDATOR_CREATION, REWARD, COMMISSION, GAS, FEE,
EXCHANGE_WITHDRAWAL, EXCHANGE_DEPOSIT, EXCHANGE_TRANSFER, EXCHANGE_BUY,
EXCHANGE_SELL, EXCHANGE_LOAN, EXCHANGE_SETTLEMENT, REBATE, FIAT_TRANSFER,
BURNED, ROLLUP, ROLLUP_FEE, PLUG, GROUP, FUNDING, INTEREST,
TRANSFER_DELEGATION_REWARD, REEVALUATION, PAYMENT, BANK_DEPOSIT,
BANK_WITHDRAWAL, MINING_REWARD
```